**Q: Which kinds of JSON requests should I be nervous about on Claude Sonnet 5.5? Most of mine look fine, and I want to know where to focus testing.**

Focus on requests where the JSON answer takes a few steps of working out. Adding up figures from a document, applying a rule to a case, and ranking a list of items all belong in that group. On tasks like these, Claude Sonnet 5.5 often answers without thinking first, and it does so particularly at `low` and `medium` effort, the lower settings of the control that governs how much it thinks.

Before you pick a fix, check how you request the JSON. Structured outputs, where the response text is JSON matching your schema, call for one set of remedies. Asking for JSON in the prompt calls for another.